**Worked Example: Sorting a Writer's Notes Into the Outline**

Suppose a protocol writer has loose notes for a drug trial and is using the clinical-trial-protocol skill from Anthropic's anthropics/healthcare repository, whose table of contents is fixed. Each note has a matching heading.

*A list of known risks* goes to 2.3.1 Known Potential Risks. Its parent, 2.3 Risk/Benefit Assessment, also holds 2.3.2 Known Potential Benefits and 2.3.3 Assessment of Potential Risks and Benefits, and follows 2.1 Study Rationale and 2.2 Background.

*An activity schedule* fits 1.3 Schedule of Activities (SoA), the last part of Protocol Summary after 1.1 Synopsis and 1.2 Schema.

*Storage conditions* belong in 6.2.3 Product Storage and Stability, within 6.2 Preparation/Handling/Storage/Accountability, which also covers acquisition and accountability; formulation, appearance, packaging and labeling; and preparation. The other parts of Section 6 are 6.1 Study Intervention(s) Administration (description; dosing and administration), 6.3 Measures to Minimize Bias: Randomization and Blinding, 6.4 Study Intervention Compliance, and 6.5 Concomitant Therapy with 6.5.1 Rescue Medicine.

*A pregnancy reporting rule* goes to 8.3.9, the last of nine subsections in 8.3 Adverse Events and Serious Adverse Events. The first eight cover the definition of adverse events (AE), the definition of serious adverse events (SAE), classification, the time period and frequency for assessment and follow-up, AE reporting, SAE reporting, reporting events to participants, and events of special interest.

*An interim analysis plan* fits 9.4.6 Planned Interim Analyses. Section 9, Statistical Considerations, places Statistical Hypotheses, Sample Size Determination and Populations for Analyses ahead of 9.4 Statistical Analyses. Other 9.4 entries address the general approach, primary efficacy and secondary endpoints, safety, baseline descriptive statistics, sub-groups, tabulation of individual participant data and exploratory analyses.